**Fields of `anthropic.SearchResultBlockParam`**

`anthropic.SearchResultBlockParam` is the Anthropic Go SDK struct that describes a Claude API `search_result` block, a piece of text retrieved by the developer. It has the fields `Source`, `Title`, `Content` and `Citations`. `Source` is a string such as a URL, and `Title` is a string naming the result. `Content` carries the retrieved text, while `Citations` holds the citation setting.

```go
anthropic.SearchResultBlockParam{
    Source:    "https://docs.example.com/auth",
    Title:     "Authentication",
    Content:   []anthropic.TextBlockParam{{Text: "Send the API key in the Authorization header."}},
    Citations: anthropic.CitationsConfigParam{Enabled: anthropic.Bool(true)},
}
```